To make his Claude Code plugin cheaper, Kofi cut each skill's description down to a few words. The always-on figure in `claude plugin details`, meaning the tokens added to every session where the plugin is enabled, dropped as he hoped. Then a teammate asked for a lint cleanup and the linting skill didn't fire.

The trimming is a likely cause. A skill's description does two jobs: it contributes to the always-on cost, and it is also what Claude matches a request against. Shortening it can therefore stop the skill from triggering.

Kofi doesn't have to wait for teammates to report such failures. After trimming descriptions, he should check triggering with a `tool_used: Skill` grader in the plugin's eval suite, the set of tests for how reliably the plugin changes Claude's behavior.